Most weeks, an auction house's cataloguing agent describes furniture and ceramics. Next month brings one sale of antique clocks that calls for different instructions, and the developer is about to duplicate the whole agent just for that run.

Claude Managed Agents makes the copy unnecessary. The settings `model`, `system` (the system prompt) and `tools` normally live on the agent object, and a session takes them from there. When one session needs something else, `client.beta.sessions.create` in the TypeScript SDK accepts the `agent_with_overrides` form in its `agent` field. The changed values hold for that session only, so later furniture sessions still use what the agent defines.

The agent must already exist before this session starts. The exact TypeScript fields of `agent_with_overrides` should be read from the TypeScript SDK repository or the relevant docs page, not guessed from cURL or another language's SDK.